**The non-UTF-8 refusal message in Claude Code**

The error message that Claude Code's Edit, Write, or NotebookEdit tool returns for a refused non-UTF-8 file gives Claude two routes. One is to make the change with a shell command that keeps the file's encoding. The other is to ask you about converting the file to UTF-8 first. Claude can also still replace the file by deleting it and creating it again with Write. In that case the new file is UTF-8, so the original encoding is lost.